**We put a customer-managed key on our production workspace but left the Default Workspace alone. That should be enough to cover our organization webhook signing secrets, right?**

It isn't. For organization webhooks (beta) on Claude Platform, coverage by customer-managed encryption keys (CMEK) depends on the Default Workspace. Endpoint names, descriptions, and signing secrets are encrypted with your key only if the Default Workspace uses a key, and a key on your production workspace doesn't meet that condition.

Even with a key on the Default Workspace, just those three fields move under it. Every other field of an organization webhook endpoint, including the endpoint URL and the event types, is encrypted with Anthropic's key.